Suppose an authorization server receives a request with `client_id=https://app.example.com/oauth/client-metadata.json` and `redirect_uri=http://localhost:3000/callback`. After authenticating the user, it notices that the identifier is a URL and issues a GET to it. The returned JSON is checked for a matching `client_id`, an allowed list containing the `redirect_uri`, and a valid structure, while a domain check against a trust policy is optional. These steps form the first half of the Client ID Metadata Documents flow in the Model Context Protocol (MCP) specification (2026-07-28).